Support staff at an online music-lesson school report that the practice-plan generator was sluggish and failed a few times last Tuesday evening. The generator calls Claude in Microsoft Foundry, and its only diagnostics are print statements with timestamps that the developer reads by eye.

Azure provides monitoring and logging for Claude usage on Foundry through its standard tools, and two of them cover different parts of this problem:

- **Azure Monitor** tracks API usage, latency, and error rates. It suits questions such as whether calls slowed down or failed more often on a given evening, and how heavy traffic was.
- **Azure Log Analytics** is used to query and analyze request/response logs. It suits a closer look at the calls in that period.

The logging services are configured within the school's own Azure subscription. Anthropic recommends logging activity on at least a 30-day rolling basis.